"Use only search and file reading, nothing else" is the line a developer keeps adding to the prompt of an agent that looks up planting guidance for a gardening app. A sentence in a prompt is a request, and she would rather the other tools were simply switched off.

Claude Managed Agents (beta) supports an allowlist on the `agent_toolset_20260401` toolset. Set `"enabled": False` in `default_config` so that tools start off, keep the `auto` permission policy there, and turn on each wanted tool by name in `configs`. In the Python SDK:

```python
agent = client.beta.agents.create(
    name="Planting guide researcher",
    model="claude-haiku-5-5",
    system="Answer the question you are given and report findings with sources.",
    tools=[{
        "type": "agent_toolset_20260401",
        "default_config": {"enabled": False, "permission_policy": {"type": "auto"}},
        "configs": [{"name": n, "enabled": True} for n in ("read", "glob", "grep", "web_fetch", "web_search")],
    }],
)
```

Only the tools named in `configs` are enabled. A narrower agent can list fewer of them, such as `read`, `glob` and `grep`. The SDK adds the `managed-agents-2026-04-01` beta header to `client.beta.agents` calls.